**Q: I already have `ANTHROPIC_API_KEY` exported, so the Google Cloud version of the TypeScript SDK should pick it up like the regular one, right?**

It won't. The `AnthropicGoogleCloud` client from `@anthropic-ai/google-cloud-sdk` never uses the credential sources of the base Anthropic SDK. It ignores `ANTHROPIC_API_KEY`, `ANTHROPIC_AUTH_TOKEN` and profile config files, and the only `Authorization` header it sends carries the Google bearer token.

To reach Claude Models on Google Cloud (Anthropic managed), give the client Google credentials. You can set up Application Default Credentials, for example with `gcloud auth application-default login`, pass a `googleAuth` or `authClient` from google-auth-library, or supply a `bearerTokenProvider` function that returns a Google access token.